**Reading a list of community legal skill matches**

To let a user compare candidates, every search match shows the skill's name, the registry it comes from, the description taken from the frontmatter (metadata header) of its `SKILL.md`, and the choices `[View full SKILL.md]` and `[Install]`. A count opens the list:

```markdown
**Found [N] skills across [M] registries:**
```

Here N is the number of skills and M the number of registries. This is how `registry-browser`, in Anthropic's Legal Builder Hub plugin from anthropics/claude-for-legal, presents what it finds.